**Q: I figured the data protection part of /review-contract is just a yes-or-no check on whether a DPA is needed. Is there more to it?**

There is considerably more. Whether a Data Processing Agreement/Addendum (DPA) is required is only the first element that the /review-contract skill in Anthropic's legal plugin tells Claude to check. Claude also reviews the data controller vs. data processor classification, sub-processor rights and notification obligations, and obligations to delete or return data on termination. Data security requirements and audit rights are on the list too, along with purpose limitation for data processing.